**Does the Anthropic and Deloitte code modernization webinar actually show a tool working on old code, and if so, what does it do?**

It does. The webinar "Transform Legacy Systems into Strategic Assets: Code Modernization with AI," from Anthropic and Deloitte, lists "Live Technical Demonstrations" among the things viewers will learn from. The tool in those demonstrations is Claude Code, and it performs two tasks. One is analyzing legacy codebases, and the other is extracting the hidden dependencies in them. Although the demonstrations are billed as live, the webinar itself is offered on demand.